Projects, in the left navigation panel of Claude Cowork, is where a user creates a classic project, a workspace for related tasks. A user with the new look who doesn't see it opens the library and selects the "Projects" tab. Clicking the "+" button, or "New" if that appears, brings up three ways to create the project. "Start from scratch" sets up a new folder with instructions and files, "Import from project" starts from an existing Claude project, and "Use an existing folder" starts from a folder on the computer.